Claude for Word is an add-in that puts Claude inside Microsoft Word for Pro, Max, Team, and Enterprise plans. Two of Anthropic's guidelines for using it safely and effectively concern control: use appropriate permissions and access controls, and maintain human oversight for client-facing work. The add-in is not recommended for final client deliverables or counterparty sends without human review, nor for documents with highly sensitive or privileged data unless proper controls are in place.